# Following one message through Claude for Google Workspace

Suppose you open the Claude sidebar in a Google Sheets file and ask, "What does column F calculate?" Claude for Google Workspace, the beta extension for Docs, Sheets, and Slides, handles the data in four places.

**On the way to Claude.** Your message, content from the open file, and any files you attached are sent to Claude to generate the response. The governing terms depend on the plan: the Consumer Terms and Privacy Policy for Pro, Max, and Ultra, and the organization's Commercial Terms and Data Processing Addendum for Team and Enterprise. The content is not used to train Anthropic's models. Use of data received from Google Workspace APIs adheres to the Google API Services User Data Policy, including its Limited Use requirements.

**In Anthropic's systems.** Inputs and outputs are deleted within 30 days, apart from the exceptions in the help article "How long do you store my organization's data?". Any custom data retention settings your organization has set are not inherited by the extension.

**In your browser.** The conversation is saved locally as chat history for that one file and comes back when you reopen Claude there. Another device or browser won't show it, and neither will a copy of the spreadsheet. Settings in the sidebar is where you clear it.

**In an audit collector, if one exists.** OpenTelemetry audit export is one of the Claude Enterprise controls that the extension supports. When a Claude admin has configured a custom OpenTelemetry collector for Office agents in Organization settings, the session sends its full audit trail there, with prompts and tool inputs and outputs included.